An Authorization Server can withhold a refresh token from a Model Context Protocol (MCP) client no matter what signals the client sends, because issuance stays subject to the server's own policies. Declaring the `refresh_token` grant type in `grant_types` shows support, and asking for the `offline_access` scope expresses a wish, but neither binds the server. For this reason SEP-2207 (dated 2026-02-04) states at MUST NOT level that clients cannot treat either step as a guarantee. Later protocol changes are absent from that finalized proposal and appear in the MCP specification and changelog.